**`pluginSuggestionMarketplaces` and `allowAllClaudeAiMcps` in Claude Code**

`pluginSuggestionMarketplaces` and `allowAllClaudeAiMcps` are managed settings in Claude Code. The first, added in version 2.1.152, lets admins allowlist org marketplaces whose plugins may be suggested via context-aware tips. The second is an Enterprise setting added in version 2.1.149, and it loads claude.ai cloud MCP connectors alongside `managed-mcp.json`.